**Raw HTTP call to get the Google identity token for Claude API federation? No CLI in my container.**

Send a GET request to the instance metadata server from inside the workload, with the `Metadata-Flavor: Google` header:

```text
GET http://metadata.google.internal/computeMetadata/v1/instance/service-accounts/default/identity?audience=https://api.anthropic.com&format=full
Metadata-Flavor: Google
```

The server returns a Google-signed identity token for the attached service account, on demand. This is the token that Workload Identity Federation (WIF) exchanges for a short-lived Claude API access token. The same URL works on Cloud Run, Cloud Functions, App Engine, and Compute Engine, and on GKE once Workload Identity binds the pod's Kubernetes service account to a Google service account. Keep both query parameters: `audience` should be the value you register with Anthropic, and `format=full` makes the token include the `email` claim.